Besides the DCF sensitivity heatmap (chart_28) and the football field of valuation ranges (chart_32), a report made with Anthropic's initiating-coverage skill needs further charts on what the company is worth. These are DCF Valuation Waterfall as chart_29, Trading Comps Scatter Plot as chart_30, Peer Multiples Comparison as chart_31, Price Target Scenarios as chart_33 and Historical Valuation Multiples as chart_34. Task 4 of the equity-research plugin's skill groups them in its Valuation section.